Developers who reach Claude through Microsoft Foundry, Claude Models on Google Cloud (Google managed), Amazon Bedrock, or Amazon Bedrock (bedrock-runtime) can receive multiple `tool_use` blocks, each a request to call a tool, in a single assistant turn. This holds for all models, with a status of available rather than beta. The capability is parallel tool use, and the Messages API delivers it on those platforms.